Jamal hosts pub trivia. A friend published a quiz game made with Claude, and Jamal wants his own movie-themed version without altering hers.

The game is a legacy artifact, one made in a chat before September 16, 2026. On Free, Pro, Max, and Ultra plans, you can build on a legacy artifact published from a chat:

1. Open the published artifact and click "Copy" to copy its code.
2. Start a new chat, paste the code, and describe the changes, for example: "Here's the code for a quiz game. Change the questions to be about movies and add a timer."
3. Refine the result like any artifact you made yourself.

Jamal's version is separate, so the original is unaffected. Do this only with artifacts from people you trust. It brings someone else's code and content into your chat, so treat it like a file from an unknown sender.